Tomás sells handmade ceramics online and asks how much to set aside for tax. Nothing in his message says where his business is based.

The tax-season-organizer skill in Anthropic's Small Business plugin settles that question before anything else. Both of its paths, the quarterly estimate and year-end 1099 prep, cover US federal tax only: self-employment tax, the federal bracket table, and the 1099-NEC and W-9 forms. For that reason, its Step 0 tells Claude to read `Country` from the `## Business context` block before choosing a mode. If the value is absent, Claude is told to ask.

The answer decides the route. A US business continues to mode selection, while any other country stops the US math. For Tomás, a missing `Country` entry means a question about his country comes before any calculation.